**Guideline-generation skill: the save confirmation**

The guideline-generation skill in Tribe AI's Brand Voice plugin ends its file save with a confirmation to the user. Once the brand voice guidelines are saved, it tells Claude to report the full absolute path of the file and to mention that the plugin's `/brand-voice:enforce-voice` command will pick the guidelines up later. The wording it gives is: "Guidelines saved to `<full-path>`. `/brand-voice:enforce-voice` will find them automatically in future sessions."